Only the longest jobs fail in a tool that turns university lecture transcripts into full study guides. They come back from the Claude Messages API with status 500, and the developer files them as server bugs.

The error body may say something else. The `timeout_error` type belongs to status 504, but the Claude API also returns it with other status codes, including a 500 when a request reaches the server's time limit before the response starts. Reading the type settles it, as in this Python check on the parsed JSON body:

```python
def is_timeout(body: dict) -> bool:
    return body["error"]["type"] == "timeout_error"
```

A 500 with type `api_error` is an unexpected failure inside Anthropic's systems. A 500 or 504 with `timeout_error` means the request ran out of time, and for long-running Messages API requests the recommended remedy is the streaming Messages API.